A value such as `claude_proj_abc123` is a project ID, and it is how a client tells the Claude Compliance API which project's attachments it wants to see. The client takes the ID as the list endpoint returns it and places it in the URL path, between `projects/` and `/attachments`. In the route `GET /v1/compliance/apps/projects/{project_id}/attachments` (List project attachments), this string is the `project_id` path parameter.